Whether you sit in a shell or in a browser, three controls over a Claude Managed Agents session are available in both places: you can write to the agent, interrupt it, and approve or refuse its tool calls. Staying in the shell requires an interactive terminal, and it is what `ant beta:sessions connect` gives you when no flag is added. Working in the browser means the Claude Console's session viewer, which the same command opens once you append `--web`. Both routes need `ant` CLI version 1.32.0 or later.